A research librarian, Owen, knows that a style guide is handed to his department's agent at the start of every session. He wants to confirm what the guide is called, where its data comes from, and whether any explanatory note goes along with it for the model.

The `anthropic_beta_deployment` data source in the Anthropic Terraform provider (public beta) exposes all three. It reads a deployment, a configured instance of an agent, whose `initial_events` are the events sent to each session immediately after creation. Under `initial_events.user_message.content`, the `document` block has three read-only attributes. The `title` string is the title of the document. The `context` string is additional context about the document for the model. The nested `source` attribute gives the source of the document data. Owen reads `title` for the name, `context` for the note, and `source` for the origin.